The MCP Governance Working Group is a Working Group within the Model Context Protocol (MCP) project. Its mission is to refine, document, and steward the project's governance processes and its community values. As MCP grows, the group gives the project a single home for revising its governance documentation. Its group type is Working Group, as distinct from the project's Interest Groups.